**Advantage Solutions' AI position going into 2026**

Advantage Solutions entered 2026 with AI experiments running in pockets across the company and no central owner for them, according to Anthropic's case study. One demo business unit had automated 90% of its scheduling for thousands of daily shifts, while most teams were still experimenting independently. The company manages roughly 70 million labor hours a year across frontline operations such as in-store product demonstrations, retail merchandising routes and overnight shelf restocking.